A developer at a small game studio has added live video to a Unity multiplayer lobby, and it has stopped working. Before spending an afternoon stepping through code, she wants a short list of the basics to rule out.

The Video SDK Unity 5-Minute Preflight Runbook is written for that moment: it says to use it before deep debugging. It belongs to the partner-built Zoom plugin, a Claude plugin in Anthropic's knowledge-work-plugins GitHub repository, and sits at `skills/video-sdk/unity/RUNBOOK.md` inside the plugin. She works through its checks on integration surface, credentials, lifecycle order, event handling and cleanup, then its quick probes and decision tree.

The runbook describes itself as a recommended operational convention, not a required skill file. The entrypoint of the skill is `SKILL.md`.